**Is a Managed Agents session limited to one repo? (Ruby SDK)**

No. When an API change touches both server code and UI code kept in different GitHub repositories, one session of Claude Managed Agents (beta) can mount both, for example at `/workspace/frontend` and `/workspace/backend`. Give each repository an address, a mount path and an authorization token, then list them as separate `github_repository` entries in the session's `resources`.

```ruby
resources = %w[frontend backend].map do |name|
  {
    type: "github_repository",
    url: "https://github.com/org/#{name}",
    mount_path: "/workspace/#{name}",
    authorization_token: "ghp_your_github_token"
  }
end

session = client.beta.sessions.create(
  agent: agent.id,
  environment_id: environment.id,
  async_tools: {type: "enabled"},
  vault_ids: [vault.id],
  resources: resources
)
```